Copying a snippet from a colleague's Opus project, the author of a fitness-class scheduling bot nearly listed `claude-opus-4-8` as the backup for declined requests. The bot itself runs on `claude-sonnet-5-6`, where that choice isn't allowed.

The array form of server-side refusal fallbacks lets a request name its fallback models, and two Sonnet models restrict the list. A `claude-sonnet-5-5` request may name only `claude-sonnet-5`. A `claude-sonnet-5-6` request may name only `claude-sonnet-5-5` and `claude-sonnet-5`. In Anthropic's C# SDK, the bot's beta messages call (`client.Beta.Messages`) can therefore carry:

```csharp
Model = "claude-sonnet-5-6",
Fallbacks = new([new("claude-sonnet-5-5")]),
Betas = ["server-side-fallback-2026-07-01"],
```

The `new(...)` wrapper is needed because a bare `[...]` doesn't compile on the request. This beta feature is documented only for the Claude API and Claude Models on Google Cloud (Anthropic managed).